After his team lead listed a code review plugin in their Claude Code marketplace as `team-review`, Kofi went looking for its skills and agents under that name and couldn't find them. They appeared under `review-kit` instead, and he suspected a broken install.

The install is fine. `review-kit` is the `name` in the plugin's manifest, the `.claude-plugin/plugin.json` file that its author wrote, and `team-review` is the `name` in the marketplace entry that lists it. If the two differ, Claude Code namespaces the plugin's components under the manifest name, not the entry name. Kofi should look for the components under `review-kit`.

The entry name matters elsewhere: the `enabledPlugins` setting uses `team-review`. Both rules are fixed regardless of the entry's `strict` field, so renaming a plugin in a marketplace entry leaves the namespace of its components at the manifest name.